**Briefing: where GC AI says its legal platform is heading**

GC AI is a platform that in-house legal teams use to research legal questions, review contracts, draft documents and communicate legal guidance. Claude powers the intelligence layer inside its proprietary legal workflows. Anthropic's customer case study on the company closes with a look ahead, summarized here in three parts.

**Architecture.** The case study reports that GC AI's architecture now supports coordinated multi-agent workflows. In such a workflow, several specialized agents each handle a different part of a task. The parts named for GC AI are retrieving relevant statutes, analyzing documents, and synthesizing findings into structured legal analysis.

**Relationship to Claude's progress.** As Claude's capabilities continue to advance, the case study says, GC AI keeps turning those improvements into deeper, more specialized legal workflows. It claims that a horizontal AI tool, meaning a general-purpose one that is not built for a single field, cannot replicate these workflows.

**Roadmap.** Cecilia Ziniti, Co-founder and CEO of GC AI, described the company's direction in her own words: "Our roadmap is focused on making the legal function operate at the speed of the business and driving more agency across all a company's legal needs." She added: "That means proactive legal operations and more strategic impact."

These three statements differ in status. Multi-agent support is described as something the architecture offers now, the use of Claude's improvements is described as ongoing, and the roadmap is Ziniti's statement of what GC AI is aiming for.